`organization_id` is a query parameter of the Claude API's List Plugins endpoint (`GET /v1/organizations/plugins`, Claude Enterprise organizations only). With a `read:org_audit` or `read:compliance_org_data` key created for all of a parent organization's linked organizations, it names a child organization to read instead of the organization the key was created in. The value is the organization's UUID or its `org_`-prefixed ID. Any other key may pass only its own organization's ID, and a different organization returns a 404. A key with no organization of its own must always pass `organization_id`.